**What has to be true for my site to count as crawlable in this audit?**

Four technical checks in the seo-ai-visibility audit checklist, from Anthropic's Small Business plugin, deal with whether crawlers can find and read a site. First, the robots rules must have no blanket disallow that blocks search or AI crawlers by accident. Second, the sitemap must be present, current, list real URLs and be referenced in robots.txt. Third, the main content must appear in the raw HTML response, so the page renders without JavaScript. Fourth, each page needs one canonical tag, the tag naming a page's preferred address, and it should point at the page itself unless the site is deliberately consolidating pages.